# Code review: setup endpoint for a Claude connector's express admin setup

**Change under review:** the endpoint that Claude calls during express admin setup for Enterprise Managed Auth (Claude Team and Enterprise plans), where a workspace administrator registers a trusted issuer of identity assertions from Claude. The exchange to support is this one:

```http
PUT /ema/trusted-issuer HTTP/1.1
Host: auth.example.com
Authorization: Bearer setup-access-token
Content-Type: application/json

{"ema_issuer": "https://identity.anthropic.com/issuers/<issuer-id>"}

HTTP/1.1 200 OK
Content-Type: application/json

{"aud_tenant": "your-tenant-id"}
```

**1. Remove the redirect.** The router forwards this path to a trailing-slash version. Claude sends the `PUT` once and won't follow a redirect, so the URL we return as `ema_setup_endpoint` must handle the request itself.

**2. Check before writing.** The handler saves `ema_issuer` and then tests the approver's role. A refusal has to leave everything unchanged, so the checks belong ahead of the write.

**3. Name the refusal properly.** Failures currently return an empty body. Send a `4xx` status with `error` and `error_description`, which Claude displays to the administrator. A user who doesn't administer the workspace gets `access_denied`. An issuer already registered by another customer's workspace gets `issuer_in_use`.

**4. Drop the comment about later calls.** It assumes Claude will come back with the same setup token. Claude uses that access token one time and doesn't store it.

**5. Correct the help text on tenant IDs.** It says that returning `aud_tenant` finishes the job for every customer. Claude fills in our tenant ID only for Claude-issued assertions. When the customer's identity provider issues the assertions, their administrator types the tenant ID into that identity provider.